**Glossary: Graders in an Eval for a Claude-Powered App**

**Grader.** The part of an eval that converts the app's output for one input into a score or a pass/fail. Four methods exist, listed roughly from cheapest to most expensive: programmatic check, pairwise blind comparison, model-graded pointwise rubric, and human spot-check. The one to use is the cheapest that genuinely measures what matters for the product.

**Constrained output space.** Outputs limited to a number, a label from a closed set, structured data or a pass/fail result. The opposite is an open-ended space, such as prose. Which kind an app produces drives the choice of grader.

**Programmatic check.** Code that tests the output directly: an exact match, a contained substring, JSON validating against a schema, a label from a fixed set, code that compiles, a test that passes. It costs nothing and is deterministic. On constrained outputs it measures the answer. On free-form prose with many valid phrasings it turns brittle, and a model judge belongs there instead.

**Pairwise blind comparison.** A judge reads the input plus two candidate outputs and picks the better one.

**Model-graded pointwise rubric.** A second Claude call that receives the input, one output and a rubric, then returns a score with a short explanation. It applies when no baseline exists, or when an absolute number per case is wanted rather than a win rate. Summaries, explanations and drafted emails are typical, since they have clear quality criteria but no single correct answer.

**Human spot-check.** A small curated subset graded by hand, for outputs where even a rubric is hard to write, such as whether a legal brief demonstrates sound reasoning. A handful of such grades may be worth more than a hundred model grades, at the price of running the eval less often.